Aisha, a grant writer at a food charity, starts a funding application with Claude on Thursday and will be away on Friday. Her usual workaround is to paste her progress into an email and hope a colleague can pick it up.

Claude Tag makes the handover easier if she starts the work in a public channel instead of a DM. Anyone who sees the thread can build on it. The programs lead can add context Aisha did not have, such as which projects the funder cares about. The bookkeeper can correct a wrong figure. On Friday a colleague can carry the task on while she is out. Claude reads every one of those replies in the thread.

Had Aisha worked in a direct message, the answers would have stayed with her, and her colleagues would have had no thread to contribute to.